Lucia is a graduate student who only needs the methods chapter of a 60-page thesis PDF while she writes analysis code in Claude Code. Her habit was to export those pages into a separate file first, so the whole document wouldn't crowd the conversation.

The Read tool's `pages` parameter makes the export step unnecessary. Claude Code 2.1.30, released February 3, 2026, added it so that Read, the tool Claude uses to open files, could read a specific page range of a PDF:

```
pages: "1-5"
```

The same release changed `@` mentions, the way a file is referenced in a prompt. A PDF longer than 10 pages now returned a lightweight reference instead of being inlined into context. Lucia can `@` mention the thesis and ask Claude to read only the pages of the methods chapter.